A QA engineer wants to confirm that a whole use case in her team's Vaadin Flow application works, such as a clerk filling in an order and saving it, but she would prefer not to launch a browser or start a server for every check. The Vaadin Skills plugin for Claude has a skill for this, `vaadin-browserless-testing`. It writes browserless tests for Vaadin Flow (Java) applications. A browserless test, in this sense, verifies a use case end to end inside the JVM, with neither a browser nor a server involved. That covers both things she wanted to avoid while still exercising the use case from start to finish. She adds Vaadin Skills to Claude from the marketplace and asks for browserless tests of the order use case.